**Q: I compared Zoom's `user:read` and `user:read:admin` and the endpoints look identical to me. Am I reading that right?**

You are. The classic OAuth scopes reference in the Zoom plugin for Claude (in anthropics/knowledge-work-plugins) gives both scopes the same 15 APIs, merely listed in a different order. Get a user, List users, Get user settings, Get a user presence status and Get a user's token all appear under each one.

What differs is the description. `user:read` is worded as "View your user information", whereas `user:read:admin` is worded as "View all user information". The API names will not help you choose between these two classic scopes, so compare those descriptions instead.